A selfie taken for facial age estimation, or a passport photo uploaded for ID verification, is deleted after a Claude user's age is checked. Any biometric information is deleted too. The party that performs the deletion is the third-party age verification provider, which for Anthropic's consumer product Claude is either Yoti or Persona.